Consulting, design and development work, backed by expertise in AI, mobile, big data and Amazon Web Services (AWS), is what one Japanese cloud integrator offers on the Service partners page of the Claude marketplace. Its entry carries a Reseller label in addition to the Preferred tier. The company listed this way is Classmethod.